Patent claim strategy calls for a patent agent or patent attorney, in the view of Anthropic's claude-for-legal README for IP work, which treats such prosecution as a specialist craft unsuited to a generalist tool. What remains in scope on patents is narrower: infringement triage, tracking portfolio renewals, reviewing IP clauses in agreements, and FTO (freedom-to-operate) triage of whether another party's patent blocks a product. For that reason, claim drafting is excluded from the IP Counsel Plugin, `ip-legal`.